**Q: My understanding is that running on Google Cloud helps Shopify keep Sidekick up around the clock, partly because more than one Anthropic model is hosted there. Have I got that right?**

Yes, that matches Anthropic's Shopify case study. It states that Google Cloud hosts multiple Anthropic models, which helps ensure that Sidekick, Shopify's AI commerce assistant for merchants, remains available 24/7. The case study credits the pairing with speed as well as availability. It says the combination of Claude's reasoning and Google Cloud's infrastructure delivers sophisticated multi-step analysis while maintaining the sub-second response times essential for natural conversation. Sidekick used Claude Sonnet 4.5 at the time of the case study.